**What PreToolUse matches on in Claude Code**

PreToolUse hooks in Claude Code, which run before a tool call is processed, match on the name of the tool. Built-in names include `Bash`, `PowerShell`, `Edit`, `Write`, `Read`, `Glob`, `Grep`, `Agent`, `Workflow`, `WebFetch`, `WebSearch`, `AskUserQuestion`, and `ExitPlanMode`. Any MCP tool name can be matched as well. `EndConversation` is the exception: PreToolUse doesn't fire for it.